**Porting notes: one Python worker, rewritten in other languages**

A team has a Python worker that calls Claude Models on Google Cloud (Anthropic managed) through the beta SDK client, and it plans rewrites in several languages. The worker reads its project and workspace from an internal config file and passes them in:

```python
from anthropic import AnthropicGoogleCloud

client = AnthropicGoogleCloud(
    project=cfg["project"],
    workspace_id=cfg["workspace"],
)
```

**What stays the same.** Every client is driven by a project ID, a workspace ID and a location, which can come from `ANTHROPIC_GOOGLE_CLOUD_PROJECT`, `ANTHROPIC_GOOGLE_CLOUD_WORKSPACE_ID` and `ANTHROPIC_GOOGLE_CLOUD_LOCATION`. The location defaults to `global` and no port should change it. No port needs a URL constant either: the client derives the endpoint, and writing one by hand in SDK code is a mistake. In all languages a value passed at construction overrides the environment.

**What changes is spelling.** Most porting slips come from the workspace name.

- Ruby needs no renaming: `project` and `workspace_id`, as in Python.
- Rust keeps the snake case but uses methods, `.project()` and `.workspace_id()`, on `google_cloud::ClientBuilder::from_env()`.
- TypeScript and PHP move to camel case: `project` and `workspaceId`.
- Java uses the camel-case name as a method, with `.project()` and `.workspaceId()` on `GoogleCloudBackend.builder().fromEnv()`.
- C# sets `Project` and `WorkspaceId` on `GoogleCloudClientOptions`.
- Go differs from C# by one letter's case: `Project` and `WorkspaceID`.

The Go port shows the pattern:

```go
client, err := googlecloud.NewClient(ctx, googlecloud.ClientConfig{
    Project:     project,
    WorkspaceID: workspace,
})
```

`NewClient` returns a `*googlecloud.Client` and an error, so the Go version has a return value to check that the Python version lacks.